# Choosing an SDK for a fail-fast tool pipeline

Suppose a batch job on the Claude API must halt as soon as a tool fails. The tool runner (beta), which automates the tool-calling loop, does the opposite by default: it passes tool errors back to Claude. What you can do about that depends on the language.

| SDK | Inspect results before Claude gets them? | Mechanism |
|---|---|---|
| Python | Yes | `runner.generate_tool_call_response()` |
| TypeScript | Yes | `await runner.generateToolResponse()` |
| C# | No | Throw `BetaToolError` to shape the error |
| Rust | No runner exists | Manual loop |

**Python.** Within `for message in runner`, wait for `message.stop_reason == "tool_use"` and then call the method. You receive a dict, `{"role": "user", "content": [...]}`. Test each block with `block.get("is_error")` and raise an exception to end the run.

**TypeScript.** Within the `for await` loop, make the call when `message.stop_reason === "tool_use"`. Skip a `content` that is a string. Otherwise look for blocks matching `block.type === "tool_result" && block.is_error`, and throw to stop. Both languages also allow the softer option of logging the error and continuing, so that Claude responds to it.

**C#.** The runner exposes no hook for viewing a tool result before it is sent. What you control is the error's content: a `BetaToolError` thrown in the tool body becomes a `tool_result` with `is_error: true` carrying what you supplied. That error still goes to Claude.

**Rust.** The SDK ships without a tool runner, so you write the manual loop, in which your own code handles tool calls and tool results.

For this job, Python and TypeScript provide the check directly inside the runner's loop.